`docker-compose.oidc.yml` adds the release's mock sign-in provider to the self-hosted Claude Managed Agents Compose stack. The server's console requires single sign-on, and the mock provider lets you try it, with throwaway data only. Make sure port 8080 is free, then restart the stack in your `docker compose` terminal:

```bash
export COMPOSE_FILE=docker-compose.yml:docker-compose.oidc.yml
docker compose up --build -d
```

The `export` applies to that terminal alone. Repeat it in every new terminal where you run `docker compose`.